Finding outside counsel at short notice can start with a professional regulator: the Law Society in Scotland, NI, Ireland, Canada or Australia, the SRA or Bar Standards Board in England & Wales, the state bar in the US, or the equivalent body in another jurisdiction. Such a regulator can direct a user to a lawyer referral service able to locate a lawyer same-day if needed, according to the stop message for same-day major-action consents. That message is part of the written-consent skill in the corporate-legal plugin of Anthropic's anthropics/claude-for-legal repository.